**Mid-stream error events in the Claude API**

A mid-stream error event is how the Claude API reports a failure during a streaming response delivered over server-sent events (SSE). Such an error can occur after the API has already returned a 200. For that reason, the standard handling built on HTTP error status codes doesn't apply to it. The SDK doesn't retry an error that occurs in a stream.